**Undoing a reset of users' MCP choices**

When a rename has wiped what users chose for an organization-pushed MCP server in Claude Desktop on 3P (third-party), the fix is to revert it, which brings back their choices and tool permissions. A new server needs a name of its own, since one that takes over a previously used name can pick up decisions people made about the old server. Both cases are handled through the `name` attribute of the `managedMcpServers` entry.